**Q: My understanding is that the cash flow check in the 3-statement-model skill only compares ending cash with the balance sheet. Is that the whole test?**

No, that comparison is one of seven. The cash flow integrity checks in the 3-statement-model skill, from Anthropic's financial-services repository, require all of the following:

- Ending cash on the cash flow statement ties to balance sheet cash.
- Monthly closing cash equals annual closing cash.
- Net income on the cash flow statement ties to the income statement.
- Depreciation and amortization (D&A) ties to its schedule.
- Stock-based compensation (SBC) ties to the income statement.
- Changes in accounts receivable, inventory and accounts payable tie to the working capital schedule.
- Capital expenditure (CapEx) ties to the DA schedule.